`model_group` entries returned by Claude Platform's Rate Limits API carry a `models` array of every model ID and alias whose usage counts against that group. Dated IDs such as `claude-sonnet-4-5-20250929` are included, and so are undated aliases such as `claude-sonnet-4-5`. Whatever model string you pass to the Messages API shows up in exactly one of these entries. The array covers just the models your organization has access to, which means two organizations may see different contents.